A rotation student holds a freshly cleaned dataset and has been asked by his advisor to report which kinds of cells it contains. He does not know what work lies between the clean file and that answer.

The single-cell-rna-qc skill, from the bio-research plugin in Anthropic's knowledge-work-plugins repository, lists five typical downstream analysis steps after single-cell RNA-seq quality control (QC). In the order listed, they are ambient RNA correction, doublet detection, normalization, feature selection and dimensionality reduction, and clustering and cell type annotation. The advisor's question belongs to the last of these. The skill's own `scripts/qc_analysis.py` pipeline calculates QC metrics, filters cells, filters genes and generates visualizations. It saves `<input_basename>_filtered.h5ad`, described as a clean, filtered dataset ready for downstream analysis.